**Q: Bumping tool versions across our Claude API integration. Which ones landed in mid-June 2026, and which beta headers go with them?**

A: Three versions arrived on June 11, 2026, and none of them needed a beta header:

- `code_execution_20260521` for the code execution tool, which disclosed the 90-second per-cell execution time limit in the tool description.
- `web_search_20260318` for the web search tool.
- `web_fetch_20260318` for the web fetch tool.

The two web versions added the `response_inclusion` parameter, which dropped consumed result blocks from the API response for agentic workflows. Note that support for all three was announced on June 11, 2026, which differs from the digits in their names.